**Foundational Literacy Before Comprehension: Rule R3.5 of `k12-lesson-differentiation`**

The `k12-lesson-differentiation` skill, one of four agent skills included with Claude for Teachers and published in Anthropic's GitHub repository anthropics/k12-teacher-skills, adapts an existing lesson into below-, at- and above-level versions. Its English language arts (ELA) reference file contains rule R3.5, a foundational literacy prerequisite check that applies only to grades K–5. Before Claude selects any scaffold for such a lesson, the rule instructs it to determine which barrier the below-level student most likely faces: a decoding/fluency gap or a comprehension/vocabulary gap. The diagnosis comes first because the two gaps require different responses.

The reasoning rests on a claim about how reading develops. In the reference's account, decoding and reading fluency are hard prerequisites for comprehension work, and comprehension scaffolds cannot compensate for their absence. A student who cannot decode a text fluently cannot be scaffolded into understanding it. The reference identifies the resulting mistake, giving comprehension scaffolds to a student whose root problem is foundational, as the most common failure mode in K–5 below-level differentiation.

Grades 3–5 receive particular attention. The default below-level profile there is a fluency ceiling, meaning adequate decoding accuracy combined with low automaticity. That low automaticity taxes working memory, which in turn degrades comprehension. For this band the skill prioritizes structures that support fluency, namely read-aloud permission, partner reading and echo reading, and uses them alongside comprehension scaffolds.

The same profile explains why the reference calls grades 3–5 the highest-risk grade band for misidentification. A student who seems to have a comprehension problem may in fact have a fluency gap.